**Q: Our observability team asks if Claude API spans can flow to our OpenTelemetry destination from Claude Models on Google Cloud (Anthropic managed). What do I tell them?**

Tell them that it depends on one check. OpenTelemetry tracing of API spans (destinations) is available on this Anthropic-operated platform only if the API tracing documentation page names the platform. Open that page and look for Claude Models on Google Cloud (Anthropic managed). A mention of Vertex AI doesn't count, since that is Google's separate platform.

The usual rule, that this platform's availability matches the first-party Claude API, doesn't settle the question, because API span tracing is one of the listed exceptions. If the page doesn't name the platform, don't plan on having those spans.